**Q: We're moving a service from plain Messages API calls to Claude Managed Agents, and I'm mapping our request options one by one. Everything we send today includes this. What's the agent equivalent?**

```json
"thinking": {"type": "adaptive", "display": "summarized"}
```

Drop it from the mapping. An agent in Claude Managed Agents has no `thinking` field, because Managed Agents sets the thinking configuration itself. On the Messages API, that field selects the thinking type for a request. On an agent, the choice is made for you.

Your agent gets adaptive thinking, where Claude determines whether and how much to think, unless it runs on a Claude 4.5 model. Those models get extended thinking with a fixed token budget that you can't change. Note too that a session's `agent.thinking` event signals progress and carries no thinking text.